An operations developer put every tool his agent uses on the allow list and deleted most of his approval handler. Some requests still land there unanswered.

In the Claude Agent SDK, no allow rule approves these calls, so they can reach the `canUseTool` callback even for an allowed tool:

* `AskUserQuestion`
* MCP tools marked `_meta["anthropic/requiresUserInteraction"]` (Claude Code v2.1.199 or later)
* connector tools the organization set to `ask`
* custom tools marked `always_ask`
* `RemoteTrigger` calls that create, change, or run a cloud scheduled task
* recognized `rm` and `rmdir` critical-path removals
* a file-reading tool's reads from a network path

He should compare the stray requests with this list and keep callback code for the ones that apply. In `dontAsk` mode, Claude Code denies most of them without calling the callback.